**To throttle a staging workspace from code, I planned to pass the `rlg_...` value as the ID and expect the cap right away. Correct?**

The plan is feasible, but two details are off. Claude Platform's Rate Limits API can change a workspace's limits through the Set Workspace Rate Limits endpoint, which sets or clears overrides for one rate limit group per call.

First, `rate_limit_id` is the top-level `id` of the matching entry in the organization endpoint's response. The `rlg_` `id` nested inside that entry's `group` is the wrong one.

Second, a change takes effect within about an hour, and the previous values keep limiting the workspace until then. After that, the lower of the workspace override and the organization-level limit applies. You need Admin API credentials, and setting workspace limits isn't available on Claude Platform on AWS.